**`allowed_source_cidrs` and Agent Proxy checks**

`allowed_source_cidrs` is an address list on an environment. It can limit the environment to the outbound addresses that it names, such as those of Claude Code's self-hosted Agent Proxy and of an orchestrator. Your own computer may not be on that list, so test the Anthropic API and the Agent Proxy key from the proxy's machine when you troubleshoot. Two parties can add an address: the organization admin who set the list, or your Anthropic account team.